**Q: Fable models and token budgets for agent loops: supported where?**

The feature is task budgets (beta), an advisory token allowance set in `output_config.task_budget` on the Messages API with the header `task-budgets-2026-03-13`. Claude Fable 5.2, Claude Fable 5.1 and Claude Fable 5 all accept one on these platforms:

- Claude API
- Claude Platform on AWS
- Claude Models on Google Cloud (Anthropic managed)
- Claude Models on Google Cloud (Google managed)
- Microsoft Foundry (hosted on Anthropic)

Microsoft Foundry hosted on Azure is the exception, with no Fable model listed for task budgets. Its list holds only Claude Opus 5.5, Claude Opus 5, Claude Opus 4.8, Claude Sonnet 5.6, Claude Sonnet 5.5 and Claude Haiku 5.5.